**Headers of List Telemetry Destination Workspaces**

The Claude API's beta List Telemetry Destination Workspaces endpoint, `GET /v1/organizations/telemetry_destinations/{destination_id}/workspaces`, lists two header parameters, and both are optional. `anthropic-version` takes a string, and `anthropic-beta` takes an array of `AnthropicBeta` values. The endpoint's curl examples for the Claude API, Claude Platform on AWS and Google Cloud all send the first header as follows and omit the second:

```
anthropic-version: 2026-10-21
```